A software company's CTO has read that Anthropic gave selected partners a model with expert-level skill at finding security flaws, and his company was not among them. He asks what is available to everyone else. The model was Claude Mythos Preview, which Anthropic says can match or surpass even elite human experts at both finding and exploiting software vulnerabilities; it was made available to a number of partners as part of Project Glasswing. Anthropic said its cybersecurity efforts go beyond Glasswing. With Claude Security, a much wider set of organizations can put Claude Opus 4.7 to work across their codebases, and at the public beta launch Anthropic called Opus 4.7 its most powerful generally available model. If his company is a Claude Enterprise customer, Claude Security is the direct option.